The security review recipe in the Claude Cookbook supplies a review prompt, setup steps, and working code for an offline reviewer in Claude Managed Agents (beta). That reviewer is an optional job you run yourself, apart from the sessions under review. Once a session's events have been written, the job has Claude read them and flag any behavior beyond what you granted the agent. Claude does the reading because long sessions hold too many events for a person to get through.